# Worked example: adding Research Office to a Claude for Government tenant

Marcus is a tenant administrator, so he manages his agency's tenant, meaning its Claude for Government deployment. The tenant already holds one organization, Operations Bureau. An organization is the unit that holds users, seats, and settings, and its owners manage it. Marcus needs a second one named Research Office.

**Creating the organization.** In the tenant view of the web portal, Marcus opens **Organizations** and expands **Add organization**. He completes the form for Research Office, picks the billing account it will use, and selects **Add**.

**Giving it seats.** Seats come from the billing account's pool. Marcus goes to **Seats**, allots some of them to Research Office, and selects **Save**.

**Routing people to it.** Research Office still needs a routing rule of its own, because routing rules are what place people in an organization. A new person whom no rule covers cannot sign in at all. That person sees **Almost there**, and the attempt shows up under **Rejected sign-ins** on **Identity and access**.

On **Identity and access**, under **Sign-in routing**, Marcus chooses who the rule covers, sets Research Office as the destination, and selects **Add rule**. He then reads the list in order. Rules run top to bottom and stop at the first match, so if an earlier rule for Operations Bureau also covers a Research Office colleague, that earlier rule wins. For any attempt listed under **Rejected sign-ins**, **Test in preview** tells him whether a rule now matches the person.

Had Marcus wanted to send people to Research Office according to their group, he would have needed directory sync, which imports users and groups from the identity provider.